# Design note: one Claude Agent SDK service, many tenants

**Goal.** A TypeScript service runs Claude Agent SDK sessions for several tenants, meaning separate customers of the same application. Each tenant's settings and memory should stay apart from the others'.

**Isolation options.** The SDK isolates tenant settings and memory with three options: `settingSources` (`setting_sources` in Python), `env` and `cwd`.

- `settingSources` chooses which filesystem settings load. With default options, a session loads the same user, project and local settings files as the Claude Code CLI. The list also governs which CLAUDE.md files load, and `[]` skips all three sources.
- `env` sets environment variables for the Claude Code process that runs the session. In TypeScript it replaces the subprocess environment, so `process.env` must be spread in to keep variables such as `PATH`, `HOME` and `ANTHROPIC_API_KEY`.
- `cwd` sets the working directory, from which Claude Code determines the project settings and hooks that load, where skills are discovered, and which project a stored session belongs to.

```typescript
const options = {
  settingSources: ["project" as const],
  env: { ...process.env, ANTHROPIC_BASE_URL: "https://gateway.example.com" },
  cwd: "/path/to/repo",
};
```

This configuration loads the project's shared settings, skips user and local settings, and sends API traffic through a gateway. Each tenant gets its own `cwd`. Running in a different directory requires starting another session with that `cwd`.

**Related options.** If sessions are to be persisted externally, the option for that is `sessionStore` (`session_store` in Python). How tool execution is sandboxed belongs to `sandbox`, which has one name in both languages.